A film production company gives Claude scheduling tools in a Slack channel for the length of a shoot, then removes them at wrap. The developer writing the provisioning script is deciding what to store for that later step.

The tools come as a Claude Tag Bundle, a named set of access. Attaching one through the Claude Tag API (beta, Claude Enterprise organizations only) returns the Bundle target, which represents that attachment and has an `id` beginning with `btgt_`. For a channel, the response looks like this:

```json
{
  "type": "slack_channel",
  "id": "btgt_011CZkZpBv9yQd6wKhAr8MnU1CZkZwPd5fSj8tMxUr3ZcH",
  "slack_channel_id": "slch_011CZkZmRt4vNq8sHbYw2KdX",
  "created_at": "2026-10-19T16:21:44Z"
}
```

Detaching takes two identifiers: the Bundle target's `btgt_` ID and the Bundle's own `capp_` ID. The script should save both in the shoot's record when it attaches the Bundle.